A franchise consultancy builds a staff-training chatbot for each restaurant brand it serves, every one on a fresh web address. On the latest release, the ownership step shows a sentence of text and nothing to copy into DNS. The developer tries reloading and switching browsers.

The chatbots use Linked billing (Claude Platform OAuth, in beta), so customers pay for their own Claude usage, and publishing can ask for a DNS TXT record in the **Prove your domain** dialog box. When the Claude Console displays a message in place of that record, the developer can't continue until the cause is resolved. One example of such a message is that the organization already has 20 domain names. The place to get help is Anthropic support, at https://support.claude.com/en/articles/9015913-how-to-get-support.